**Six subheadings and a 10-11px font**

Six groups organize the table of data sources and calculations at the back of a single-company earnings preview. Rows fall under Financials, Valuation, Estimates & Consensus, Transcript Claims, News & Analyst Commentary or Stock Performance, and each group gets its own subheading. A reduced type size of 10-11px is used for this part of the HTML report. These layout instructions for the appendix come from earnings-preview-single, a skill in the partner-built S&P Global plugin in the anthropics/financial-services repository.